An accountant at an advisory firm needs each Claude project reported two ways: by the internal department paying for it and by the client engagement it serves. One project also serves two clients at once, and she'd like its cost shared between them.

Project tags, in beta on Claude Enterprise plans, cover the first need. A project can carry up to 16 separate tags, so an Owner can create `cost_center` and `client_matter`, and each project gets a value for both. Each report view is then one choice in the "Group by" menu under Spend by project. The second need isn't supported: a tag holds only one value per project, so a project's spend can't be divided between two values of `client_matter`.